`request_sent_wall_ms` is an optional number on `SDKResultMessage`, the final result message in the TypeScript Agent SDK. It holds the epoch milliseconds at which Claude Code dispatched the API request, and it is meant for joins against server-side timestamps. The field is present only together with `user_message_uuid`, on a success result whose turn sent an API request.

```typescript
request_sent_wall_ms?: number;
```